**Q: Is there a right order for filling in Claude Desktop's third-party inference setup window, and will it tell me if I mistype something?**

Yes to both. The in-app configuration window, opened with **Developer → Configure Third-Party Inference…** once Developer Mode is enabled, lists its sections in the left sidebar, and you should work through them in the order shown. Each section corresponds to one group of configuration keys, which are the named settings that end up in the profile you deploy. As for mistakes, the window validates values while you enter them.